**Reacting to each Claude reply in the Ruby tool runner**

*New to the Anthropic Ruby SDK. My beta tool runner loops through tool calls by itself, but I want to run some of my own code every time Claude finishes a reply, like printing only the text. Which method do I use?*

Call `#each_message` on the runner returned by `client.beta.messages.tool_runner`. It hands your block each message after Claude responds, which makes it a good fit for filtering content or triggering actions. To keep only the text, select the `Anthropic::Models::Beta::BetaTextBlock` entries from `message.content`:

```ruby
runner.each_message do |message|
  text_blocks = message.content.grep(Anthropic::Models::Beta::BetaTextBlock)
  puts "Claude says: #{text_blocks.first&.text}" unless text_blocks.empty?
end
```

The `unless text_blocks.empty?` check skips any message that contains no text block.